**How a session's credential gets into each check**

Each check, the description of a request that Claude Code's self-hosted Agent Proxy sends to Anthropic, has a field of its own for the session's Anthropic-issued credential. For a credential usable only through the proxy, the field carries the matching Anthropic token held by the proxy, one the Anthropic API accepts directly. The proxy gets the credential from a header the session sends it and then removes that header, which is `Proxy-Authorization`.